**Staging org, partner org, trusted org: how does the sandbox rule sort them?**

*Our Managed Agents sessions run in our production Claude organization. Sandbox code, on `limited` networking, holds keys from three others: our own staging organization, a partner's, and one we've made a trusted organization.*

The Claude API restrictions on limited cloud sandboxes in Claude Managed Agents (beta) treat every Claude organization except the one running the session as "another organization". Your staging organization falls in that group although your company owns it, and so does the partner's. Access tokens and API keys from trusted organizations don't count as another organization's, so the third key is exempt. That exemption has one exception: it doesn't hold when a call triggers a Claude Code routine.